Freeing a small AI team to work on product innovation instead of building and maintaining agent infrastructure was the effect of one decision at StackBlitz, the maker of Bolt. The company had its own internal agent and a v2 of it under consideration. Dominic Elm, StackBlitz's Founding Engineer, explained that it made sense to adopt something so many people already used. What the team adopted was the Claude Agent SDK, which arrived while that overhaul was being planned.